**The follow-up request and its conversation history**

The follow-up request in Claude API tool use is the one that returns a tool's output to Claude, and it must include the complete conversation history plus the new result. After a single tool call, that history contains three messages:

1. The original user message.
2. The assistant message with the tool use block, where Claude asked for the call.
3. The user message with the tool result block, which reports what the tool returned.